Members of a gardening-advice app wait through several weather and soil lookups with only a spinner. The developer wants one line per step, with no reasoning on screen.

Progress updates fit. They are short notes that Claude writes between tool calls, and their display setting is in beta on select models, including Claude Opus 5.5. On the Messages API it takes two things: `thinking.display` set to `"updates"` and the required beta header `thinking-display-updates-2026-08-18` on each request. In the Python SDK, where `tools` and `messages` hold the app's tool definitions and conversation:

```python
response = client.beta.messages.create(
    model="claude-opus-5-5",
    max_tokens=16000,
    thinking={"type": "adaptive", "display": "updates"},
    betas=["thinking-display-updates-2026-08-18"],
    tools=tools,
    messages=messages,
)
```

Amazon Bedrock (bedrock-runtime) takes the beta differently, in the `anthropic_beta` array of the request body:

```json
"anthropic_beta": ["thinking-display-updates-2026-08-18"]
```

The app then shows every thinking block that has text.